Two developers at an education startup disagree about which Claude model was set up for a piece of agent work on Amazon Bedrock. Ingrid remembers one setting and her teammate remembers another, and neither kept notes on the effort or speed values.

They can read the thread's record instead. Get Session Thread (Amazon Bedrock), an endpoint of the Claude API's beta Managed Agents interface, retrieves one execution thread of a session, and its example response includes an `agent.model` object with four fields: `id`, `effort`, `inference_geo` and `speed`.

```json
"model": {
  "id": "us.anthropic.claude-sonnet-5-5",
  "effort": {
    "type": "low"
  },
  "inference_geo": "inference_geo",
  "speed": "standard"
}
```

In this example `id` is `"us.anthropic.claude-sonnet-5-5"`, `speed` is the string `"standard"`, and `effort` is an object, so its value sits at `agent.model.effort.type`. Ingrid calls `GET /anthropic/v1/sessions/{session_id}/threads/{thread_id}` for the disputed thread and reads those fields.